# Design note: what belongs in setup and what belongs in runtime for Claude Managed Agents

An integration with Claude Managed Agents splits into definitions that persist and runs that happen repeatedly. An agent (model, tools, skills, system prompt) and an environment (the sandbox configuration) are reusable. A session is one run that uses them.

**Setup lives in files.** Agents and environments are version-controlled definitions. Write them as `agents/<name>.md` and `environments/<name>.yaml`, then sync them with the `ant` CLI (version 2.18.0 or later):

```sh
ant apply --dry-run -v agents/<name>.md environments/<name>.yaml
ant apply agents/<name>.md environments/<name>.yaml
```

The first command prints the plan and changes nothing. The second asks and then creates the resources. Their IDs land in `claude-lock.json`, which should stay beside the files, since without it the next `ant apply` creates duplicates.

**Runtime starts at session creation.** The application copies the IDs it needs into its own config or environment variables and uses them when it creates sessions. Two properties of that call shape the error handling:

- Creating a session resolves its resources. A mount that is wrong, for example a repository or file mount, surfaces right there, ahead of any token spend. Handle errors from `sessions.create()` with that in mind, and treat them as a cheap early check on the mounts.
- Creating a session does not by itself provision the sandbox. Do not write logic that reads a successful creation as proof that the container exists.